**`jq` on the poller host**

`jq` is a requirement on the poller host for the example spawn script of Claude Managed Agents (beta), which launches one self-hosted sandbox per session. The poller, `ant beta:worker poll --on-work`, passes the claimed work item to the script as JSON on standard input. The script uses `jq` to pull out the `secret` field and exports the result. Never log the value.

```bash
ANTHROPIC_WORK_SECRET="$(jq -r '.secret // empty')"
export ANTHROPIC_WORK_SECRET
```